**Same service, two auth systems**

Having a native API key for Linear or Notion does not settle how an agent in Claude Managed Agents signs in to that service's hosted MCP (Model Context Protocol) server. REST API authentication and MCP authentication are separate systems, even under one vendor. Before storing anything in a vault for `mcp.linear.app` or `mcp.notion.com`, check which kind of secret you hold: servers like these typically expect an OAuth bearer token, not the REST key.